Whose prices apply when `claude-opus-4-8` rescues a request that `claude-fable-5-2` declined partway through its output? Opus 4.8's own rates cover the rescue, while the mid-stream decline is still billed normally. Cache repricing needs no action from the developer, because the Claude API applies it automatically. A decline that happens before any output is a distinct billing case, outside this rule. The rule belongs to server-side refusal fallbacks, the opt-in beta enabled through the `fallbacks` parameter.